**Buying Claude on a GSA schedule or cooperative contract**

Government buyers who want to purchase Claude on an existing contract can find it on the GSA Multiple Award Schedule. Cooperative contracts carry it as well, such as NASPO ValuePoint and OMNIA Partners. According to Anthropic, these vehicles are reached through the reseller and distributor that serves government entities but not commercial ones, which is Carahsoft.